The Activity Feed of an organization's Compliance API logs the creation and deletion of Agent Skills and Skill versions on Claude Platform, as long as the Compliance API is on. It covers changes made from the Claude Console, a CLI sign-in, or a Developer API key. Anything done while the Compliance API is off goes unrecorded and can't be recovered later, so set it up before depending on this audit trail.